Claude Opus 4.6 diagnosed a waterfall graph bug on the first try during bolt.new's early testing, Anthropic reported on February 9, 2026. A developer there had seen the bug fail five-plus attempts with the previous model. Claude Opus 4.6 found eight parallel HubSpot API searches firing simultaneously, along with additional queries that bypassed rate-limit protection because they used raw fetch instead of the project's rate-limited wrapper.